Some errors in Falcon Fusion workflow YAML would show up only at deploy time if nothing checked the file earlier. Validating the YAML locally, ahead of import, catches them. That local check, along with a version constraint on each action, is how the CrowdStrike Falcon Fusion plugin heads off common failures, by the account of its listing in the Claude marketplace.